**I assumed Perplexity picked a single Claude model and ran everything on it. Was that the case?**

No. According to Anthropic's customer story, Perplexity, the conversational answer engine, used three Claude models: Claude 3.5 Sonnet, Claude 3 Opus and Claude 3 Haiku. Employing several models let Perplexity optimize cost, performance and accuracy for both its free users and its paid users. The story also says that the capabilities of those three models allowed the Perplexity team to add new features and functionality to the platform without compromising on cost. Each model had its own role: Claude 3 Haiku served the free tier, while Claude 3 Opus and Claude 3.5 Sonnet were offered to paying users.